**Claude apps gateway log warnings in Claude Code 2.1.290**

The Claude apps gateway received two logging improvements in Claude Code 2.1.290, released October 5, 2026. It began logging a warning during the last 30 days before the expiry of the certificate that it presents to the identity provider. Its existing warning for an upstream whose cloud credentials or connection fail was also extended to end with the underlying cause.